**Decision guide: record the verdict or escalate it?**

The Claude Cookbook's Python fraud review agent, running on Claude Managed Agents with MongoDB Atlas, has two custom tools for the end of a review.

| | `record_decision` | `escalate` |
|---|---|---|
| Purpose | Persist the final verdict | Send a risky case to a human for the final decision |
| Required | `transaction_id`, `decision`, `reasoning` | `transaction_id`, `recommended_decision`, `reason` |
| Optional | `confidence`, `risk_factors`, `escalated`, `recommended_decision` | `confidence` |

Both `decision` and `recommended_decision` accept only `approve` or `reject`, and `risk_factors` is an array of strings. A successful `record_decision` call returns `{"recorded": True, "decision_id": ...}`.

Escalation is intended for medium-confidence, high-value, structuring or fraud-ring cases. Evidence for the last category comes from `detect_fraud_ring`, which takes an `account_id`, traces that account's sender-to-recipient chain with a `$graphLookup` pipeline (`max_depth` defaults to 4), and summarizes any circular-flow, mule or layering pattern.

The escalation criteria reach the agent through the tool's declaration. Like every custom tool for a Claude Managed Agent, it is a dict with `"type": "custom"`, a `name`, a `description` and a JSON Schema `input_schema`:

```python
{
    "type": "custom",
    "name": "escalate",
    "description": "Send a risky case to a human reviewer for the final decision. Use for "
    "medium-confidence, high-value, structuring, or fraud-ring cases.",
    "input_schema": {
        "type": "object",
        "properties": {
            "transaction_id": {"type": "string"},
            "recommended_decision": {"type": "string", "enum": ["approve", "reject"]},
            "confidence": {"type": "number"},
            "reason": {"type": "string"},
        },
        "required": ["transaction_id", "recommended_decision", "reason"],
    },
}
```

Unlike the five data tools, `escalate` has no handler function. The host application's loop routes it to the human reviewer.